A documentary filmmaker discovers that a critic's video essay includes two minutes of her film with commentary over it. She wants it removed and asks whether the critic's use is legally protected.

Anthropic's ip-legal plugin, in the claude-for-legal repository, has a takedown skill for DMCA notices, and it leaves that judgment to a lawyer. The skill calls fair use "the paradigmatic uncertain call." It tells Claude to walk the four fair-use factors and flag them, and an attorney decides whether to proceed.

Its stated reason is that sending a takedown or a counter-notice on an assumption is "a one-way door." In `/ip-legal:takedown --send`, a fair-use gate runs early, and a result of "debatable" or "likely" fair use stops the draft and routes it to attorney review. The filmmaker would receive the factors set out for her attorney, with no verdict from Claude.